**Q: Once I list subagents in Claude Managed Agents, the agent is limited to that list, right?**

Not by default. With the `multiagent_20261001` type, inline agents (unsaved agents defined when work is handed out) are on, so an agent with listed subagents can still delegate to inline ones until you turn them off.

Two switches govern this. `subagents.inline_agents` decides whether the session's agent may define an inline agent while delegating. `workflows.inline_agents` decides whether a workflow, the program that runs many agents in the background, may define inline agents, and the workflow writes a system prompt for each one it defines. Both start enabled, and either is turned off with `{"type": "disabled"}`.

Managed Agents is in beta, and on Amazon Bedrock the `multiagent` block accepts only the `coordinator` type.